**App integrations** is the Claude Console page, at `platform.claude.com/keys/app-integrations`, that lists App Attest registrations from every workspace in your organization, as used by the beta Claude for Foundation Models Swift package. Its **Workspace** column shows where each integration belongs, and the **Workspace** filter limits the list to one workspace. To revoke an entry, open the **More actions** menu (three dots) at the end of its row, select **Revoke**, and confirm. Revocation is permanent.